**Q: Is it safe to assume a plugin version upload that ended in a 500-range status left nothing behind?**

No. With `POST /v1/organizations/plugins/{plugin_id}/versions` in the Claude Enterprise Plugins API, the version can exist despite the error. A `503` with `registration_pending` tells you the version was stored and its registration did not complete. Any other `5xx` leaves the matter open: the version might have been stored.

Prepare for this before sending the files. Save the plugin's `latest_version_id`, because you need that earlier value to find out whether a failed upload was stored. In the Python SDK:

```python
client = anthropic.Anthropic()

plugin = client.organization.plugins.retrieve("plugin_01Hq3vX8kZcN2mB7pR4tY9wL")
latest_before_upload = plugin.latest_version_id
```